**Does Adspirer Marketing Analytics & Attribution have a separately named analytics tool for each ad platform? That's how it looked to me.**

Yes. The Adspirer Marketing Analytics & Attribution plugin in the Claude marketplace lists eight ad-platform tools, each ending in `_ads_analytics`: `google_ads_analytics`, `bing_ads_analytics`, `meta_ads_analytics`, `tiktok_ads_analytics`, `linkedin_ads_analytics`, `amazon_ads_analytics`, `walmart_ads_analytics` and `chatgpt_ads_analytics`. Microsoft Advertising appears under its Bing Ads name, which is why there is a `bing_ads_analytics` tool. Three more tools cover Google's measurement products and follow a different naming pattern: `google_analytics`, `google_search_console` and `google_tag_manager`. The plugin is read-only by design, so it uses these tools to read and analyze data.